**`access_transparency_enabled`**

`access_transparency_enabled` is the name of the Access Transparency setting in the response to `GET /v1/compliance/organizations/{organization_id}/settings`, part of Anthropic's Compliance API. Its `type` is `boolean`. It belongs to the settings that report a compliance arrangement with Anthropic, so it states whether the arrangement is in place at the organization level. The endpoint always includes it in the `settings` array.

```json
{
  "name": "access_transparency_enabled",
  "value": true,
  "type": "boolean"
}
```